**Replaying several turns without stopping at the first (Managed Agents, Python)**

A Claude Managed Agents (beta) session's history can hold finished turns followed by new work. Anthropic's Python reference tool loop (`anthropic` 2.19.0+, Python 3.11+) therefore treats "done" as reversible: `session.status_running`, `user.message` or `user.define_outcome` marks the turn unfinished again. What marks it finished, and clears pending calls, is `session.status_idle` with any stop reason but one. The exception leaves the loop answering calls, and its `stop_reason.type` is `requires_action`. Send the `user.message` before starting the loop, which ends at once if the last turn in history is over.

```python
done = event.stop_reason.type != "requires_action"
```